The Claude SDKs send the `agent-memory-2026-07-22` beta header on all Claude Managed Agents memory store calls, in place of `managed-agents-2026-04-01`. The versions announced with this change on July 2, 2026 are Python 0.116.0, TypeScript 0.110.0, Go 1.56.0, Java 2.48.0, Ruby 1.55.0, PHP 0.36.0, C# 12.35.0, and CLI 1.16.0.